Grace's team has just finished rewriting the first module of an order system. It compiles, and the team wants to tick it off and start on the second one.

The Code Modernization plugin for Claude Code sets a stricter bar. Its `modernize-status` command, which recommends the next step, tells Claude never to call a built module done until two conditions hold: `verify` says PROVEN, and a person has signed it. PROVEN is one of three verdicts, alongside PARTLY PROVEN and NOT PROVEN, that `/code-modernization:modernize-verify` writes to `VERIFICATION.md`. The command also tells Claude to put `verify` ahead of building the next module. For Grace, the recommended order is to verify module one before building module two, and module one is done only with PROVEN and a signature.